Complex search tools need several search fields filled in accurately and matching specific patterns. Multi-agent architectures depend on consistent communication between agents to stay performant and stable. Data extraction often feeds downstream systems that rely on error-free, consistent formats. Anthropic lists these three accuracy-critical cases as uses for structured outputs, the Claude Developer Platform feature that makes responses match specified JSON schemas or tool definitions.